A logistics company is changing the credentials for a nightly job that has Claude summarize delivery delays. The job will now use a service account key scoped to the whole organization, and the engineer needs to say which workspace the requests are for.

The Claude API takes this information in a request header. When the API key is a personal key or a service account key scoped to the organization, set the workspace ID in the `anthropic-workspace-id` request header. The nightly job's new key meets that condition, so its requests should carry the header with the ID of the intended workspace.

Because the job is written with the Anthropic TypeScript SDK (`@anthropic-ai/sdk`), the engineer has a per-request option for selecting the workspace. A colleague running the same job with an organization-scoped personal key would set `anthropic-workspace-id` too.